At a law firm, the IT manager bills software costs back to the matter each lawyer worked on. Dozens of claude.ai projects get opened, and having a staff member label each one with a matter number is slow work she would like to stop assigning.

She is the kind of user the Admin API for project tags is meant for. Anthropic aims it at IT teams and admins in Claude Enterprise organizations that charge Claude spend back to cost centers or client-matter numbers. Through the Admin API, the firm's own systems can tag claude.ai projects without anyone doing it by hand, and usage and cost reports group by those tags. The feature was announced on Dec 10, 2026 in beta, so her firm must be an eligible Claude Enterprise organization to use it.